A QA tester has been handed a freshly deployed agent runner on Cloudflare and needs to confirm that a session really starts a container end to end.

For the Cloudflare Containers demo in anthropics/claude-quickstarts, he works from the `cloudflare-containers/` directory. The agent and environment IDs come from `claude-lock.json`, keyed by the file that declares each resource:

```sh
lock=../webhook-demo/claude-lock.json
agent=$(jq -r '.resources["./agents/webhook-demo.md"].id' "$lock")
environment=$(jq -r '.resources["./environments/webhook-demo.yaml"].id' "$lock")
ant beta:sessions create --agent "$agent" --environment-id "$environment" \
  --initial-event '{type: user.message, content: [{type: text, text: "Which tools do you have? Try each one."}]}'
npx wrangler tail
```

The `ant beta:sessions create` call opens a session whose first event is a `user.message`. Then `npx wrangler tail` streams the logs, where a working deploy shows `[webhook] polled work=...` followed by the container's own JSON log.